**Q: What credentials does the QuickDesign CLI repo need before its publish workflow can push to npm?**

Maintainers of the QuickDesign CLI (`@quickdesign/cli`) do a one-time setup in two steps:

1. Create a granular access token on npm with scope `@quickdesign`, read+write access and bypass-2FA.
2. Add the token to the repository as a GitHub secret named `NPM_TOKEN`, under Settings → Secrets and variables → Actions.

This setup supports the GitHub Actions workflow in `.github/workflows/publish.yml`, which runs `npm publish` when a tag is pushed to `main`. It is done once for the repository, not for each release.